**The `nextflow run` command in the nextflow-development skill**

`nextflow run` is the command with which the nextflow-development skill (bio-research plugin, Anthropic's knowledge-work-plugins repository) launches an nf-core pipeline on real data in Step 5. It takes the pipeline name, a version, the Docker profile, a samplesheet listing the input files, an output directory and a genome.

```bash
nextflow run nf-core/<pipeline> \
    -r <version> \
    -profile docker \
    --input samplesheet.csv \
    --outdir results \
    --genome <genome> \
    -resume
```